# Questions and answers: seeing what Claude Tag and scheduled tasks are doing

The answers below describe additions from the Claude Code 2.1.323 release of November 12, 2026.

**An admin wants to read what was said in a Claude Tag session that began in Slack. Where is it?**
The release brought Claude Tag sessions started in Slack into the Compliance API. Two operations were named: listing the sessions and reading their transcripts. The addition was for Enterprise plans and was in beta.

**The same admin wants network events rather than transcripts. Is that the same place?**
No. Network events are on the Network events tab of Claude Tag's Activity page.

**Must that download cover the whole organization?**
It does not have to. The release added a Scope filter to the tab, which lets admins download one scope's events instead of the whole organization's.

**A scheduled task in Claude Code on the web never started. Does anyone hear about it?**
For one cause, a failure notification was added. It is sent when the run can't start because the task's settings require a sandbox that isn't available where the task runs.

**Can deleting a cloud session affect scheduled tasks?**
Yes. Deleting a session can pause the scheduled tasks that run in it. Claude Code on the web gained a warning in the cloud session's Delete dialog that appears when this will happen.

| You want | Look at |
|---|---|
| Slack session list and transcripts | Compliance API (Enterprise, beta) |
| One scope's network events | Activity page, Network events tab, Scope filter |
| Notice of a run that couldn't start for lack of a sandbox | Failure notification |
| Effect of a deletion on scheduled tasks | Delete dialog warning |